Get User AI Call Summary Detail is a Zoom Phone API endpoint that appears in the Call Logs table of the Zoom plugin's granular OAuth scopes reference. The Zoom plugin is a partner-built Claude plugin in anthropics/knowledge-work-plugins. Its reference gives three scopes for this endpoint: `phone:read:ai_call_summary`, which carries no suffix, along with `phone:read:ai_call_summary:admin` and `phone:read:ai_call_summary:master`.